**I assumed a Sonnet model can't pick up reasoning from an Opus model. Is that still so if I hand a conversation to Claude Sonnet 5.6 midway?**

It depends on which Opus version you start from. Claude Sonnet 5.6 reads thinking blocks (the reasoning portion of a response) written by Claude Opus 5.5 and Claude Opus 5. Claude Sonnet 5.5 can't read blocks from those two models.

On the Claude API, a conversation moving to Claude Sonnet 5.6 behaves like this:

| Previous model | Reasoning kept? |
|---|---|
| Claude Opus 5.5 | Yes |
| Claude Opus 5 | Yes |
| Claude Sonnet 5.5 | Yes |
| Claude Opus 5.6 | No |

Claude Opus 5.6 is the one to watch: handing its conversation to Claude Sonnet 5.6 doesn't preserve the reasoning.